Computer use, the beta capability in Claude Cowork and Claude Code that lets Claude click, type and navigate apps on your screen, is slower than connectors. A connector is a direct integration with a service such as Gmail, Google Drive, Microsoft 365 or Slack. When Claude has to work through the screen instead, the task takes longer. For that reason Anthropic advises connecting the tools you use most wherever possible. Computer use runs in the Claude Desktop app on macOS and Windows for Pro, Max, and Ultra plans.